**Q:** I want one Python helper that builds both replies to a Claude Managed Agents custom tool call, the approval and the output. Can it write the call's ID under a single key, or are there two separate IDs to track?

**A:** There is one ID and there are two keys. Both replies point to the `id` of the same `agent.custom_tool_use` event, but each event type names the field differently. `user.tool_confirmation`, which carries the allow or deny decision, uses `tool_use_id`. `user.custom_tool_result`, which carries the tool's output, uses `custom_tool_use_id`.

```python
confirmation = {
    "type": "user.tool_confirmation",
    "tool_use_id": event.id,
    "result": "allow",
}
result = {
    "type": "user.custom_tool_result",
    "custom_tool_use_id": event.id,
    "content": [{"type": "text", "text": output}],
}
```

Have the helper choose the key from the event type. Both dictionaries are sent with `client.beta.sessions.events.send`.